**Q: I just want to animate one still image, no dialogue. That's literally image-to-video, so in QuickDesign I should go with `seedance-2.0-i2v`, shouldn't I?**

No, not under the `quickdesign` skill, which guides Claude's use of the `quickdesign` CLI. It warns that the name "i2v" (image-to-video) is misleading. The reference-to-video model, `seedance-2.0-r2v`, also accepts a single-image-to-video flow: you pass one `--reference-image`. The skill calls the reasoning from "animate static images" to `seedance-2.0-i2v` a silent regression, and it keeps R2V as the default even for one still with no speech and no need for several references. Its argument is that i2v adds nothing, and that choosing it forfeits `@Image1` references, multiple `--reference-image` flags and `--reference-audio` voice continuity, which the next iteration of the task may need.